A warehouse supervisor named Tomas notices a message from Claude in his team's logistics channel, even though nobody mentioned it. He wonders whether someone triggered it by accident. Nothing went wrong. With Claude Tag, the product that brings Claude into a workspace's channels and threads, tagging Claude is how most tasks start, but it is not the only way. Once Claude is active in a channel, it can also pitch in on its own when it sees a way to help. If Tomas would rather hear from Claude only when someone calls on it, he can say so in the channel. How proactive Claude is, from replying only when tagged to acting on its own, is set per channel and can be changed by asking Claude there, unless an admin has locked the setting.